The **Federated agent access** page is where admins manage Claude Tag's federated connections, which let Claude authenticate to company systems with short-lived signed tokens. It sits under **Claude Tag** in the admin settings sidebar, at `claude.ai/admin-settings/claude-tag/federated-cloud-access`. Only an organization Owner, or an admin who holds full Claude Tag management permission, can connect a gateway, a cloud role, or an authorization server there. The page is missing for organizations whose compliance configuration excludes federated agent access.